`structuredContent` is the field of a Model Context Protocol (MCP) tool result that carries structured output. In specification version 2026-07-28 it accepts any JSON value: an object, an array, a string, a number, a boolean or null. If the tool defines an `outputSchema`, the optional JSON Schema describing its expected output, the value conforms to that schema.

```json
"structuredContent": {
  "temperature": 22.5,
  "conditions": "Partly cloudy",
  "humidity": 65
}
```